# Zoom Meeting SDK for Linux and Zoom Video SDK compared

The partner-built Zoom plugin in the GitHub repository anthropics/knowledge-work-plugins includes a skill named `meeting-sdk/linux`, which covers C++ meeting bots. The skill separates two Zoom SDKs by the job each one does. The Meeting SDK for Linux enters a meeting that already exists and takes part as a bot. The Video SDK hosts custom video sessions.

| Question | Meeting SDK (Linux) | Video SDK |
|---|---|---|
| What is it for? | Joining existing meetings as a bot | Hosting custom video sessions |
| How does it appear? | Visible participant | Session participant |
| Is there an interface? | None, it is headless | A custom UI is optional |
| How does it authenticate? | JWT, plus an OBF or ZAK token for external meetings | JWT only |
| How is raw data reached? | `StartRawRecording()` must be called | Direct access |
| Where does it run? | Linux only | Windows, macOS, iOS, Android |

Headless means that the program runs without a GUI, which the skill ties to Docker and server deployments. Raw data means the meeting's audio and video as the bot captures them. On the Linux SDK, according to the skill, audio comes as PCM at 32kHz, either mixed or per user, and video frames come as YUV420 in contiguous planar format.

The skill credits the Linux Meeting SDK with several more features. A GLib event loop handles asynchronous callbacks, pre-built Dockerfiles exist for CentOS and Ubuntu, and PulseAudio virtual devices supply audio in headless environments. A bot can also manage breakout rooms programmatically, send and receive in-meeting chat, and control local, cloud and raw recording.